**Does listing batches use page numbers, offsets, or something else?**

It uses cursors. The List Message Batches endpoint of the Claude API (`GET /v1/messages/batches`, in the beta API reference) has two optional query parameters for pagination, and each one is a string holding the ID of an object that marks your position. Give an ID as `after_id` and the API returns the page of results immediately after that object. Give it as `before_id` and you receive the page immediately before it. For example:

```bash
curl "https://api.anthropic.com/v1/messages/batches?after_id=msgbatch_013Zva2CMHLNnXjNJJKqJ2EF" \
    -H 'anthropic-version: 2026-10-21' \
    -H "Authorization: Bearer $ANTHROPIC_API_KEY"
```

This call fetches the page that follows the batch `msgbatch_013Zva2CMHLNnXjNJJKqJ2EF`. The only other query parameter is `limit`, which sets the page size.